**Launching the app and connector sign-up at the same moment**

People who sign up through Claude's **Continue with Claude** dialog box need your sign-in button to get back in. That matters if you want Anthropic able to enable the box right when it approves your OAuth app: you must be ready to show the button to all visitors the moment the app turns **Active**. If you are, pick as many as 10 tested connectors, each with a server using the app's client ID, before submitting the app. They're submitted just after it. The Claude Console option for this beta flow, when displayed, is **Include your connectors**.